`settings.enabled` is a Boolean on `anthropic_beta_claude_tag_slack_channel`, the Anthropic Terraform provider resource that represents a Slack channel set up for Claude Tag. It says whether Claude is on. A channel's `true` turns Claude on in that channel even when the channel's workspace stores `false`. Null clears the value, and a cleared setting is inherited.

```terraform
settings = {
  enabled = true
}
```